`GET https://api.zoom.us/v2/users/me/recordings` is the Zoom REST API call that the Recording & Transcription guide in the partner-built Zoom plugin for Claude uses to list a user's cloud recordings over a date range. It takes `from` and `to` query parameters and an `Authorization: Bearer` header. The guide makes each date a date-only string with `toISOString().split('T')[0]`:

```javascript
const to = new Date().toISOString().split('T')[0];

const response = await axios.get(
  `https://api.zoom.us/v2/users/me/recordings?from=${from}&to=${to}`,
  { headers: { 'Authorization': `Bearer ${accessToken}` }}
);
```

The listed recordings are read from `response.data.meetings`.